**Claude Code sandbox settings can break Cowork on Windows**

Setting `sandbox.enabled` and `sandbox.failIfUnavailable` both to `true` in Claude Code's managed settings makes Cowork tasks fail on Windows computers running Claude Desktop. Administrators resolve this by taking the `sandbox` block out of whichever form of managed settings those computers use: a registry policy or a `managed-settings.json` file. Shell commands continue to run in Cowork's own virtual machine after the block is gone. Members report this problem as a message beginning "Sandbox required but unavailable".